**I'm scripting around the Admin API's external key validate call. What branches do I need for the result?**

Three. The call, used after an encryption key event from Claude's organization webhooks (beta), is:

```
POST /v1/organizations/external_keys/{external_key_id}/validate
```

1. `status` is `failure` and the `error` message says to try again: do what the message says, then validate once more.
2. `status` is `failure` with any other message: move on to troubleshooting the customer-managed encryption key (CMEK).
3. `status` is `success`: continue to a per-workspace check instead of exiting.

The third branch matters because validation tests one workspace at most. Your key management service (KMS) might still refuse others, which can happen with an AWS key policy that lists workspaces. Check every workspace that uses the key.